"A profile built from a forced fit is worse than a sparse profile built from what's actually true." That reasoning governs how Anthropic's regulatory-legal plugin sets up users whose work falls outside its usual practice settings, for example maritime, tribal court, military justice, amicus-only, pro bono panel, academic consulting, public international law or international arbitration. Claude is instructed to work from the user's free-form description and to mark each template field as filled, adapted or left empty. The rule appears in `/regulatory-legal:cold-start-interview`, in the claude-for-legal repository.